**One column in my hillclimb report is a percentage and the next is a number with ±. What decides that?**

The `kind` field of each `Metric` in the `hillclimb/v2` `state.json` decides it, and it takes one of three values. A `"binary"` metric is displayed as a percentage with the count (n/N). A `"float"` metric is displayed as mean±sd, the mean with its standard deviation. A `"judge"` metric is a float score that also carries an `explanation` for each rep, meaning each repeated run of a case.

```json
[
  { "id": "compiles", "kind": "binary" },
  { "id": "overlap", "kind": "float" },
  { "id": "clarity", "kind": "judge" }
]
```

Here `compiles` is the percentage column and `overlap` is the ± column.